A node group template in Idira Secure Workload Access (SWA) determines the SPIFFE ID that a workload receives. You fill in the template to get the ID needed when federating to the Claude API. SWA has one default for Kubernetes and another for Unix hosts:

```text
Kubernetes:  spiffe://<trust-domain>/<node-group>/ns/<namespace>/sa/<service-account>
Unix hosts:  spiffe://<trust-domain>/<node-group>/workload/<identifier>
```

These are the defaults, and a node group can use a custom template.